Half of the runs of a Java crop-rotation advisor finish cleanly and half crash, though its developer suspects that every run receives the same oddly shaped reply from the Claude API. The clean runs only log that a reply arrived. The crashing runs go on to read one particular field.

That split matches the default behavior of the Anthropic Java SDK. A response that doesn't match the expected type raises no exception when it is received. `AnthropicInvalidDataException` appears only when code directly accesses the property whose type is wrong, so a code path that skips the property never sees an error.

To make both paths fail at the call itself, check the whole response upfront with `validate()`:

```java
import com.anthropic.models.messages.Message;

Message message = client.messages().create(params).validate();
```